**Q: If the market research in grow-pipeline turns up nothing new, does the run stop there? I'd guess it needs some finding to work from.**

It keeps going. In Anthropic's Small Business plugin, the `grow-pipeline` skill treats a quiet market as a valid answer that does not stall the chain. When nothing material changed, it tells Claude to say so in three lines and move on.

The checkpoint after Step 1, the market read on competitors and demand, is deliberately small. Claude is to show the owner the read and ask exactly one question: whether it changes who to target. After that, the chain proceeds to Step 2, where `lead-finder` builds the prospect list with the market context carried in as targeting input.